Teams running Claude Managed Agents can trace token usage to the agent behind a session, the environment where the session ran, or the deployment that started it. Usage from outside a managed session shows null in all three breakdowns, and a session not started by any deployment shows null in the deployment one. On the Claude API's Get Token Usage By Dimension endpoint, which is in beta, the matching `group_by[]` values are `agent_id`, `environment_id` and `deployment_id`.

```
GET /v1/organizations/analytics/usage?starting_at=2026-03-01T00:00:00Z&group_by[]=agent_id&group_by[]=environment_id
```